Moving a streaming Messages API app from the Claude API to a cloud platform doesn't have to cost it the live status line shown while Claude reasons. The same beta, with all of the feature's supported models, is offered on Microsoft Foundry, Claude Platform on AWS, Amazon Bedrock and both variants of Claude Models on Google Cloud, Anthropic managed and Google managed. The `bedrock-runtime` endpoint of Amazon Bedrock differs, since it lists models individually. That status line comes from thinking titles, enabled by the `thinking-display-titles-2026-12-01` beta header.